Claude Opus 4.7 marks the dividing line between two token-to-word ratios, because the current tokenizer arrived with that model. Under the current tokenizer, a 1M-token context window such as the one on Claude Opus 5 corresponds to roughly 555k words or 2.5M Unicode characters. Claude models from before it fit about 750k words into the same 1M tokens.